**Q: My lead asked me why we should bother moving to version 1 of Claude Code Action, and honestly I couldn't say. What's supposed to be better about it?**

The Claude Code Action migration guide, which covers v0.x to v1.0, names three key improvements. The first is automatic mode detection, which means you no longer configure the `mode` input by hand. The second is simplified configuration through two unified inputs, `prompt` and `claude_args`. For example, the old `direct_prompt` becomes `prompt`, and `max_turns` becomes the `--max-turns` flag inside `claude_args`. The third is what the guide calls "Better SDK Alignment", which it describes as closer integration with the Claude Code CLI.